A freelance web developer is curious how people inside Anthropic use their own coding tool, and she would like to see real configurations instead of polished marketing examples. The place to look is the GitHub repository anthropics/claude-code-playground. It is a playground of Claude Code setups, skills and demos, maintained by the Anthropic DevRel team, and it holds things that the team "found useful or fun and wanted to share."

She should know its status before she relies on it. The README says plainly: "This is not an official Anthropic product." When she mentions an idea from it to a client, the accurate description is that Anthropic's DevRel team shared it in a playground repository, and not that Anthropic ships it as a product.